**Decision guide: omit it, mark it pending, or write a set phrase**

The template used by the `/pre-meeting` skill in Anthropic's Claude for Financial Advisors plugin treats different kinds of missing information differently. The first question is whether the prep reads the system at all, because a "— pending" marker may name only a system that the prep actually reads.

| Situation | What the prep document does |
|---|---|
| No custodian is connected | Leaves out "Open account alerts" and "Scheduled transfers"; never writes "pending" |
| No analytics ran | Leaves out "Current positioning" and the portfolio analytics block, with no line saying they weren't run |
| The CRM has not confirmed an action item from the last meeting as done | Lists it with its assignee (advisor or client) and the status "unknown — pending CRM" |
| No concerns, or no life events or personal dates | Writes "none noted" in Relationship Signals |
| No alts (alternative investments) platform was read | Omits the "Alts held away" line entirely |
| The alts check failed | Writes "not checked — run /alts-brief if the household holds alts" |
| Nothing was excluded from the computed total | Omits the Data Note's "Figures computed on" line |

Two cases are easy to misjudge. A platform whose holdings the document already reads, such as Addepar, does not count as an alts read, so its alternative positions remain under Holdings.

The second case concerns accounts. "Figures computed on" gives a dollar total and names, with its value, each position proxied or left out at the advisor's direction. An account outside the confirmed set is not an exclusion, and that line never names it.

When a custodian is connected, "Since We Last Met" shows its alerts that need a reply or are marked urgent, each with a masked account number.